A real estate app has an agent write listing descriptions as text files. The agent's turn has finished, and the backend now has to pull those files in and publish them.

In a Claude Managed Agents (beta) cloud session, files written to `/mnt/session/outputs/` are retrievable through the Files API. List the files scoped to the session, skip those that can't be downloaded, and fetch the rest. In TypeScript, with `@anthropic-ai/sdk` 0.88.0 or later:

```ts
for await (const f of client.beta.files.list({
  scope_id: session.id,
  betas: ["managed-agents-2026-04-01"],
})) {
  if (!f.downloadable) continue;
  console.log(f.filename, f.size_bytes);
  const resp = await client.beta.files.download(f.id);
  const text = await resp.text();
}
```

`scope_id` narrows the list to this session, and `betas` supplies the header that the filter requires. Each entry exposes `filename` and `size_bytes`, so the app can match a file to its listing. `resp.text()` returns the description itself.